Anthropic's case study on micro1, a recruiting company that runs technical interviews with Claude, reported three headline results. micro1 conducted over 3,000 AI interviews per day. It reduced recruitment costs by 85% compared to traditional methods. It also achieved 5x higher pass rates in human interviews, meaning the interviews conducted by people rather than by the AI.